**What the conversation history looks like after a turn that paused twice**

Two pauses and a finish produce three responses, yet the history shows a single `assistant` message. Blocks from the third response, which stopped with a value such as `end_turn`, are added to the message that already holds blocks from the first two. The only exception is the rare `schema_enforcement_failed` case, where that response is discarded. The user's next message follows, and its request carries no resumption token, since the turn has ended. This is how Resumable Messages, a Claude API beta using the `resumption-2026-10-08` header, close a turn.